Rebuilding an assistant turn from only its `tool_use` blocks is a mistake when thinking is on in the Claude API. The Messages API is stateless by default, so the follow-up request carries the history, and during tool use that history must include the `thinking` blocks from the most recent assistant message. Filtering or editing the content risks dropping them. Copy the whole `content` array of the response into an `assistant` message exactly as it arrived, then add the tool results as the next `user` message. This practice is called preserving thinking blocks.